**Troubleshooting a first round with AI using the 4D Framework**

These entries apply the 4D Framework for AI Fluency, taught in Claude Academy's AI Fluency for Builders course, to problems a builder may notice after trying a task with AI. The framework's competencies are Delegation, Description, Discernment, and Diligence.

**Symptom: You used the output right away and found the flaw later.**
The competency involved is Discernment, which means evaluating what AI gives back before acting on it. Concerns about evaluating AI output, or about how far to trust it, belong here. The evaluation comes first and the action second.

**Symptom: Something you shipped broke, and your explanation is that AI wrote it.**
This is a Diligence gap. Diligence means that the final result is fully yours, regardless of AI's role. For builders it takes in responsibility, testing, and accountability for shipped work.

**Symptom: You cannot assign the task to a single competency.**
Nothing is wrong. Most real tasks draw on more than one of the four, so a task that needs both a review of AI's draft and tests before release involves Discernment and Diligence together.

**Symptom: The round is over and you are unsure what to take from it.**
Use the reflection that closes the course's 4D Framework exercise. Look at what AI returned and answer three prompts: which competency felt natural, which one caught you off guard, and what one thing you would change on the next pass. A builder who found the request easy to write but accepted the reply unread might record Description as natural, Discernment as the surprise, and "review before running" as the change.